**Q: Honestly, isn't it safer to mark most things as must-have so nothing important slips out of the launch? I assumed Claude's spec-writing skill would go along with that.**

The `write-spec` skill in Anthropic's product-management plugin advises the opposite. P0 is its label for Must-Have requirements, the ones a feature cannot ship without, and the skill says to "be ruthless" about them. Its reasoning is that the tighter the must-have list, the faster you ship and learn. It also warns that the label loses its meaning when overused: "If everything is P0, nothing is P0." Every must-have should therefore be challenged with the question "Would we really not ship without this?"